An operations engineer wants to classify server alerts from a shell script and get a predictable JSON reply, without writing an application or escaping quotes in a long JSON string.

The `ant` CLI supports JSON outputs, the structured outputs feature that makes Claude's response follow a schema. The engineer passes a YAML body to `ant messages create`, here through a `<<'YAML'` heredoc:

```bash
ant messages create <<'YAML'
model: claude-opus-5-6
max_tokens: 1024
messages:
  - role: user
    content: "Classify this alert: disk on db-2 is nearly full."
output_config:
  format:
    type: json_schema
    schema:
      type: object
      properties:
        host: {type: string}
        urgent: {type: boolean}
      required: [host, urgent]
      additionalProperties: false
YAML
```

The body holds `model`, `max_tokens`, `messages`, and `output_config`. Nested under `output_config` is `format`, which contains `type: json_schema` and the `schema` itself. Claude returns the JSON in the response's text content block.